**Q: How do I keep my MCP server configuration off Claude Code's command line? My app uses the TypeScript Agent SDK.**

Use the option that version 0.3.326 of the Claude Agent SDK for TypeScript added:

```ts
mcpServersDelivery: 'initialize'
```

It sends `mcpServers` in the initialize request instead of on Claude Code's command line, and it needs the bundled Claude Code or newer. The same release deprecated command-line delivery, `'argv'`, which was then the default, and announced that a later release would default to `'initialize'`. Apps running an older Claude Code must update it or set `'argv'`. The switch came as a breaking change in 0.3.333, which affected apps that start their own Claude Code older than 2.1.326 with stdio, HTTP or SSE `mcpServers`.